The `updates` array on a `marketplace_updated` activity, which the Claude Compliance API returns from `GET /v1/compliance/activities` after an admin updates an organization marketplace, contains one object per setting change. An entry has three fields. `type` names the marketplace setting that changed and is either `default_installation_preference` or `unspecified`. `previous_value` is the value immediately before the change, empty when the setting was not set. `current_value` is the value immediately after the change, empty when the setting is no longer set.